Enterprise Search, a plugin in Anthropic's knowledge-work-plugins repository, sends one query to all connected tools simultaneously. Its README describes three steps. Claude first decomposes the question, then runs targeted searches across every connected source, such as chat, email or cloud storage, and finally synthesizes the results into a single coherent answer. That answer carries source attribution, meaning it indicates where the information was found.